# Comparing the four Zoom Cobrowse SDK credentials

A Zoom Video SDK App issues four Cobrowse credentials, copied from Zoom Marketplace (marketplace.zoom.us) → Video SDK App → Cobrowse tab. The zoom-cobrowse-sdk skill, in the partner-built Zoom plugin of the anthropics/knowledge-work-plugins repository, sorts them by purpose and by whether they may reach the browser.

| Credential | Type | Purpose | Where it may appear |
|---|---|---|---|
| SDK Key | Public | CDN URL and the JWT `app_key` claim | Client side is safe |
| SDK Secret | Private | Signing JWTs | Server side only |
| API Key | Private, optional | REST API calls | Server side only |
| API Secret | Private, optional | REST API calls | Server side only |

Only the SDK Key is public. It has to be, since it is embedded in the address from which the customer page loads the SDK. The skill's CDN example fetches the script from this URL and exposes it under the global name `ZoomCobrowseSDK`:

```javascript
loadJs(`https://us01-zcb.zoom.us/static/resource/sdk/${ZOOM_SDK_KEY}/js/2.13.2`);
```

The SDK Secret is the opposite case. It signs the JWTs (the tokens that authenticate customers and agents), and the skill marks it as something that must never be exposed client-side. In the skill's quick start it sits on a server: Zoom's official sample token endpoint, cloned from `https://github.com/zoom/cobrowsesdk-auth-endpoint-sample.git`, is set up with `npm install`, given a `.env` file, and launched with `npm start`. That file holds both SDK values and a port:

```bash
ZOOM_SDK_KEY=your_sdk_key_here
ZOOM_SDK_SECRET=your_sdk_secret_here
PORT=4000
```

The SDK Key therefore shows up in two places, the browser and the token server, while the SDK Secret shows up only on the server.